Per-request middleware in the Anthropic SDK runs for a single request and requires no change to the client. In Python it is attached with `with_middleware()`. Below, `logging_middleware` and `timing_middleware` are developer-written middleware functions. The call to `claude-opus-5-6` passes through both, whereas other requests made with `client` pass through the logging one only. The method returns a copy that shares the client's HTTP client and should not be closed.

```python
client = Anthropic(middleware=[logging_middleware])

message = client.with_middleware(timing_middleware).messages.create(
    model="claude-opus-5-6",
    max_tokens=1024,
    messages=[{"role": "user", "content": "Hello, Claude"}],
)
```